**The matter-briefing skill: purpose and inputs**

Anthropic's claude-for-legal GitHub repository includes a Litigation Counsel plugin, `litigation-legal`, built for in-house counsel who own many matters at once. One of its skills, `matter-briefing`, produces a deep briefing on a single litigation matter so that counsel are ready before an update to the general counsel (GC) or a call with outside counsel. The briefing covers the matter's current posture, what has changed, the next deadline, open questions and a risk re-assessment check.

The skill states its goal in terms of reading time. Counsel should get a clean read on one matter "in the time it takes to walk to a conference room," and that read has four parts: current posture, what's changed, what's next and what's worth reconsidering.

Four files feed the briefing, all kept under `~/.claude/plugins/config/claude-for-legal/litigation-legal/`. The path segment `[slug]` stands for the matter's identifier.

- `matters/_log.yaml` holds the matter's structured row.
- `matters/[slug]/matter.md` holds the narrative intake.
- `matters/[slug]/history.md` is the event log.
- `CLAUDE.md` supplies the risk calibration and the relevant stakeholders.

The calibration file is loaded so that a label such as "risk: high" means something specific instead of something generic.

Length follows the record. The skill tells Claude that a briefing is not marketing: it should say what is known, flag what is not, and avoid padding. When a matter was just opened and its history is thin, a short briefing is the correct result.